Input validation in Claude API tool use is the check an application performs on the arguments Claude generates for a tool call, and it should always happen before the tool executes. With a user-defined tool, Claude produces the inputs and the application runs the function. Take a `get_weather` tool whose schema requires `location` and restricts `unit` to `celsius` or `fahrenheit`. Validating a call to it would include confirming that `location` is present and that any `unit` is one of those two values, and only then running the lookup.